**Which "finished" goes with which "began"?**

A construction-estimating service in Java logs how long each stage of an agent's background job takes. The developer pairs every finish with the latest start and prints raw IDs in place of stage names.

The job is a workflow run in Claude Managed Agents (beta), one execution of an agent-written program, and its named stages are phases. Neither `workflow_run.phase_started` nor `workflow_run.phase_ended` has the phase's name. Both include `workflow_run_phase_id`, which is matched against the `id` values in the `phases` list of `workflow_run.created`. The end event also has `phase_started_id`, the `id` of the start event that it closes, so pairing needs no guessing.

| JSON | Java | PHP | C#, Go |
| --- | --- | --- | --- |
| `workflow_run_phase_id` | `workflowRunPhaseId` | `workflowRunPhaseID` | `WorkflowRunPhaseID` |
| `phase_started_id` | `phaseStartedId` | `phaseStartedID` | `PhaseStartedID` |

The lookup needs a fallback label, because a phase might not be in `phases`.